The finance lead at a fitness-coaching startup wants every software charge to come through AWS Marketplace, while the engineers want new Claude features as soon as they are released. Today their workout-plan generator calls Claude on Amazon Bedrock.

Claude Platform on AWS covers both wishes. It is an alternative to Claude on Amazon Bedrock that Anthropic operates. Billing goes through AWS Marketplace, which settles the finance question, and access to features is typically same-day, which is what the engineers asked for. The word "typically" matters for planning: same-day access is the usual case rather than a guarantee for every feature.

Because the team already uses Bedrock, it has a prepared path for the move. Anthropic provides a migration guide for existing Bedrock users, and the team can follow it to move the generator to Claude Platform on AWS.